**Q: How exact does the match have to be for a Claude API prompt cache hit? Is "semantically the same" good enough?**

It has to be exact to the byte. The Claude API derives the cache key from the exact bytes of the rendered prompt up to each breakpoint, meaning each block that carries a `cache_control` marker. Equivalent meaning doesn't count.

Position determines the damage. A single differing byte at position N invalidates the cache for all breakpoints at positions >= N. Suppose one breakpoint sits on your last system block and another on the latest user turn. A one-byte difference inside the system prompt invalidates both, since both lie at or after the change. A difference inside the messages invalidates the later breakpoint, while the bytes up to the system breakpoint remain the same.